An instructional coach reviews tiered geography handouts before they reach classrooms, and she checks that the standard printed on each one matches the state's wording exactly. She wants to know whether Claude is allowed to shorten or reword it.

Under the `k12-lesson-differentiation` skill from Anthropic's k12-teacher-skills repository, it is not. Once Claude resolves a Social Studies standard in the Learning Commons Knowledge Graph, a connector that provides academic standards across all 50 states, the skill tells it to extract three things: the verbatim statement text, the standard's `code`, and its `caseIdentifierUUID`. The `caseIdentifierUUID` is the identifier Claude is to store, because the skill marks it as required for all subsequent calls. As for the wording, the instruction is direct: "Use statement text verbatim in all output." The coach should therefore expect the retrieved text, unparaphrased, wherever the standard appears.